**Actor types with an IP address and user agent**

In Claude Compliance API activity records such as `abuse_decision_received`, the `actor` object's `type` identifies who acted. Five types each carry `ip_address` and `user_agent` plus their own identifying fields:

- `api_actor`: `api_key_id`
- `user_actor`: `user_id` and `email_address`
- `admin_api_key_actor`: `admin_api_key_id`
- `service_account_actor`: `service_account_id`
- `unauthenticated_user_actor`: an optional `unauthenticated_email_address`, which may be null

```json
{ "type": "api_actor", "api_key_id": "...", "ip_address": "...", "user_agent": "..." }
```